**The `claude-gateway` service account, Model Garden and `403 PERMISSION_DENIED`**

The `claude-gateway` service account is the identity Claude apps gateway uses for model requests to Google Cloud's Agent Platform, and Model Garden is where each Claude model gets enabled for the project. A gap in either produces `403 PERMISSION_DENIED` on those requests. To make the runtime use the account, set `--service-account` on Cloud Run or bind it through Workload Identity on GKE. Separately, enable every Claude model you need in Model Garden. The Cloud Run flag looks like this:

```bash
--service-account="claude-gateway@${PROJECT_ID}.iam.gserviceaccount.com"
```